All 25-35 charts and a minimum of 12-20 tables belong inside the finished equity research initiation report that Claude assembles with the initiating-coverage skill. The charts are to be embedded throughout the report, and each table is to be extracted and included with none left out. These requirements close out the Task 5 (Report Assembly) workflow, whose checklist reads "Embed every chart (all 25-35 charts throughout)" and "Extract and include every table (12-20 tables minimum)." The skill lives in the equity-research plugin of Anthropic's financial-services GitHub repository.